Claude for small business limits what Claude can see to what the connected account is allowed to see, and only when a workflow the owner has turned on needs it. Permissions already set in each tool still apply. Anthropic's example is that an employee who can't see something in Gmail or Docusign today can't see it through Claude. Owners also see which tool Claude is touching before anything runs, and they can disconnect any tool in Settings.